**I always read through `git diff` before I commit anyway, so clicking approve on each of Claude's edits feels like doing the review twice. Which Claude Code mode matches how I work?**

`acceptEdits` fits that workflow. It's the Claude Code permission mode meant for people who want to check changes afterward, either in their editor or with `git diff`, instead of approving each edit inline as Claude proposes it. On your computer, Claude writes to files in your working directory without stopping, and you review the result once the edits are in place.

The mode doesn't remove every prompt. Shell commands beyond its auto-approved filesystem commands and the built-in read-only set can still ask for your approval.